Users of a homework tutoring app sometimes see an error after stepping away for ten minutes. The developer needs to know which failures can be recovered by resending the conversation and which should surface.

The app uses message threads, the Claude Messages API beta (`message-threads-2026-08-12`) where continue requests send only new messages. In the hand-written pattern, three values of `error.details.error_code` lead to a replay: `thread_not_found`, `thread_already_continued` and `thread_continue_in_flight`. A replay sends your full history plus the new messages in a fresh `thread={"type": "create"}` request. The Python handler around the continue call, where `error_code(e)` reads that field and `replayed` marks a last reply that came from a replay:

```python
except anthropic.APIStatusError as e:
    code = error_code(e)
    if code == "thread_unsupported_request" or (code == "thread_not_found" and replayed):
        threaded = False
    elif code not in ("thread_not_found", "thread_already_continued", "thread_continue_in_flight"):
        raise
```

Setting `threaded = False` stops threading the conversation. Any other code is re-raised.